# Review of a proposed telemetry setup for Claude Desktop

An administrator drafted these notes for the **Telemetry & updates** page of the Enterprise Admin Console, which manages Claude Desktop settings for an organization.

```text
1. OpenTelemetry collector: http://otel.example.com
2. Telemetry: leave untouched, so nothing is sent
3. Product analytics: not linked to any user
4. Keep only your organization ID and restrictions on disk: on,
   and rely on crash reports for support
```

**Line 1 needs a different scheme.** A collector set on this page must use an `https://` endpoint, such as `https://otel.example.com`.

**Line 2 has the default backwards.** Essential telemetry (crash and error reports) and non-essential telemetry (product analytics) both run until an administrator turns them off on this page. In Claude Desktop 20.3155.0 or later, the organization's data terms can also turn off the essential kind. An admin console deployment uses the usual telemetry categories, keys, and egress hosts unchanged.

**Line 3 is incorrect.** The app automatically attributes both crash reports and product analytics to the organization. Product analytics are additionally attributed to the Claude account of the signed-in user.

**Line 4 contradicts itself.** That switch trims the configuration copy on devices (releases before 2.7032.0 ignore it). Beginning with the first launch after the trim, the app sends Anthropic no crash reports even while **Block essential telemetry** is off, though an app already running keeps sending them until it relaunches. Either leave the switch off or plan to collect logs from devices yourself. The switch doesn't stop error stack traces or performance timings, which leave the device while **Block essential telemetry** is off.